**Which numeric IDs does Zoom RTMS use for transcript languages such as Japanese or German?**

Japanese is 20 and German is 14. Zoom RTMS transcription supports 36 languages, and the media-types reference in the RTMS skill of the Zoom plugin for Claude (anthropics/knowledge-work-plugins) lists IDs for eight common ones:

| Language | ID |
|---|---|
| English | 9 |
| Chinese (Simplified) | 4 |
| Chinese (Traditional) | 5 |
| Japanese | 20 |
| Korean | 21 |
| Spanish | 28 |
| French (France) | 13 |
| German | 14 |

The ID goes in `src_language`, the transcript setting for a fixed requested language. To force that language, also set `enable_lid: false`, since Language Identification is enabled by default.